A legal-transcript summarizer caps each upload at a token ceiling that its developer tuned while running Claude Sonnet 4.6. On a trial with a newer Claude model, transcripts that used to pass are now rejected by that ceiling, though not a word of them has changed.

The tokenizer explains it. A tokenizer is the component that splits text into tokens, the pieces a model processes. Claude 4.7 and later models, together with Claude Mythos Preview (`claude-mythos-preview`), use a newer one that yields approximately 30 percent more tokens for identical text than earlier Claude models. A transcript measured at 100,000 tokens on an earlier model would come to roughly 130,000.

Since 30 percent is an approximation, the developer should recount real transcripts with Token counting on the Claude API, passing the new model's ID, and reset the ceiling from those results.